**Q: A customer sent only a STEP file. I figured Claude for Manufacturing would pull the holes, pockets and tolerances straight out of it. Won't it?**

Not in that way. A STEP file carries bodies, not a feature history, so path C1 of `rfq-to-quote` has no list of holes and pockets to read. It recognises them from faces, and each one counts as a reading to confirm at the point in the workflow called Gate 3.

Tolerances are not taken from the STEP file at all on this path. Every tolerance comes from a drawing or from the customer's text, and otherwise it goes on the `unreadables` list. Path C1 itself is marked unverified and has never been run through the Fusion connector.